**Half our services run Opus 5.5 and half run Opus 5.6. Can one migration plan to Claude Fable 5.2 cover both, and what stays untouched?**

One plan covers most of it. Claude Opus 5.5 and Claude Fable 5.2 use the same Messages API and tool use patterns. Both always think adaptively, and both return a 400 error for forced tool choice, so those parts of your requests carry over.

```python
model = "claude-opus-5-5"  # Before
model = "claude-fable-5-2"  # After
```

Claude Opus 5.6 has the same prices, rate limits and default effort as Claude Opus 5.5, so most steps apply with `claude-opus-5-6` as the ID you replace. Plan first for its differences: model switches, fallback models, structured output limits and prefix checks.